`thinking` blocks stay in the history when a Claude API conversation changes models. A filter on `type == "thinking"` that runs at the switch edits the conversation, and under preserved thinking that edit can cause a break such as `predecessor_missing`, the chain-check result for a thinking block removed from the middle of the replayed sequence. The filter is also unnecessary for avoiding errors: the model check has no error setting, and the API drops a block that the current model cannot read instead of rejecting the request.